**Hey all, I'm pairing tool calls with their results for a Claude Managed Agents debug view. Built-in calls pair up nicely with `agent.tool_result`, but everything else is orphaned. Where are those results?**

They arrive under other event types, because the result event depends on the kind of tool:

- Built-in tools from `agent_toolset_20260401`: the call is `agent.tool_use` and the result is `agent.tool_result`.
- MCP tools: the call is `agent.mcp_tool_use` and the result is `agent.mcp_tool_result`.
- Custom tools: the call is `agent.custom_tool_use`, and the result comes from your side. Your client sends it as `user.custom_tool_result` through `POST /v1/sessions/{id}/events`.

The stream echoes `user.custom_tool_result` back, so your view can pick up the custom results from the same stream as the other two kinds.